An online shop gives its support agent a refund tool, written in-house, and sets a rule that governs when the agent may call it. The tool's script and its payment credentials sit on the same machine where the agent runs shell commands. Does the rule protect those credentials?

It does not. In Claude Managed Agents (beta), that rule is a permission policy, and what it decides is whether the model's call to a tool runs. With a self-hosted sandbox, the policy does nothing to stop code on the worker's host from reaching a custom tool's code or credentials directly. Such code includes `bash` commands that the agent runs, so a shell command could get at the payment credentials without any refund tool call being made.

If the refund tool needs `always_ask` or `auto`, the shop should serve it from a process that the sandbox can't reach.